# The old directory and the new one in a Docker Compose upgrade of self-hosted Claude Managed Agents

A Docker Compose upgrade of self-hosted Claude Managed Agents keeps two releases on disk together. The new release is extracted and given a copy of the settings before the maintenance window, while the old archive, images and settings are retained for a rollback.

The new side needs a permanent directory, because the stack will run from wherever the archive is unpacked. A umask stricter than `022` stops the new stack from starting, so run `umask 022` before extracting in that case.

Content reaches the new directory in three ways:

1. **Settings are copied by command.** From the old Compose directory, with the old stack running:

   ```bash
   releases="<directory>"
   tar -xzf "$releases/<archive>.tar.gz" -C "$releases" &&
   sh "$releases/<archive>/compose/keep-names.sh" && cp .env compose.config.yaml "$releases/<archive>/compose/"
   ```

   Here `<directory>` is the permanent directory's full path and `<archive>` omits `.tar.gz`. Before the copy, `keep-names.sh` saves the database and volume names in `.env` so that the new stack finds the data. Resolve any failure before editing new files.
2. **Operator-added files are copied by hand.** Confirm that relative paths in custom Compose files still resolve.
3. **Edits to other shipped files are repeated.** An old copy would wipe out the new release's changes.

Release-specific changes also belong on the new side. They accumulate: begin with the newest "From" list and finish with the one for the installed release. Unless an item states an exception, apply them before the window and only to new files, since an unsupported setting prevents the old release from starting.